**Q: How does the speculative caching example tell Claude which part of the prompt to cache? I assumed the big document went in the system prompt.**

It goes in a user message. The Claude Cookbook's speculative prompt caching example (May 15, 2025, Python, `claude-sonnet-5-5`) keeps the `system` prompt to one short sentence about analyzing database internals. The large context, two SQLite files, sits in a content block with `"type": "text"`, and that block is marked for caching by adding `"cache_control": {"type": "ephemeral"}`:

```python
initial_message = {
    "role": "user",
    "content": [
        {
            "type": "text",
            "text": context_text,
            "cache_control": {"type": "ephemeral"},
        }
    ],
}
```

Here `context_text` stands for a string holding a timestamp followed by `btree.h` and `btree.c`. This message is what the app sends early to warm the cache while the user types.